An esports-analytics team is building an internal admin panel and wants one screen for adding, editing and removing the URLs where Anthropic sends organization alerts.

Those URLs are organization webhook endpoints (beta, Claude API), and the Admin API covers each button:

```text
GET    /v1/organizations/webhooks                         list
POST   /v1/organizations/webhooks                         create
GET    /v1/organizations/webhooks/{webhook_endpoint_id}   get one
POST   /v1/organizations/webhooks/{webhook_endpoint_id}   update
DELETE /v1/organizations/webhooks/{webhook_endpoint_id}   delete
```

The edit form can offer five fields, because an update changes `url`, `name`, `description`, `enabled_events` or `state`. Updates use `POST`, the same method as creation, with the endpoint's ID in the path. An Admin API key can make all of these requests, and each one needs the `anthropic-beta: webhooks-2026-10-07` header. The organization must have organization webhooks turned on, or requests return a `404`.